**Q: We're using the new beta version of Claude projects. What happens to someone's projects there when we take them off the org?**

They stay attached to that person's account. In the new version of projects (beta), a user removed from a Claude Team or Enterprise organization keeps their projects with their account, and the remaining members can't open them. The projects aren't lost: re-add the account to the organization and they come back.

Don't count on an organization data export as a workaround. The Primary Owner's export includes a removed user's data, but it doesn't yet cover the new version of projects (beta).